A Claude Enterprise organization with many projects receives 100 rows at a time by default and can ask for anywhere between 1 and 1000. To continue past the first batch, it takes the `next_page` value from the response and sends it back unchanged, stopping when that field is null. On the Claude API's beta Get Project Usage endpoint (`read:analytics` scope), the batch size goes in `limit` and the cursor goes in `page`.

```bash
curl "https://api.anthropic.com/v1/organizations/analytics/projects?limit=1000" \
    -H 'anthropic-version: 2026-10-21' \
    -H "Authorization: Bearer $ANTHROPIC_API_KEY"
```